Seven kinds of tool can be connected to one software engineering plugin from Anthropic: chat, source control, project tracker, knowledge base, monitoring, incident management and CI/CD. In plugin files, those categories are written as `~~chat`, `~~source control`, `~~project tracker`, `~~knowledge base`, `~~monitoring`, `~~incident management` and `~~CI/CD`, each a stand-in for the product that the user actually connects. This list of seven belongs to the Engineering plugin in the anthropics/knowledge-work-plugins repository on GitHub.